**How an attestation comment gets permanently deleted**

A comment stored with an attestation can be lost for good without the member who deletes it ever having read it. On claude.ai's Security posture page, this happens when someone clears the attestation. Visibility makes no difference: the clear takes the comment even when the page hides it from that member. No undo exists for the deletion that **Clear attestation** performs.